# Why did my Claude Code mod's pane draw nothing?

**What does Claude Code expect from the hook?** A `ui.render` hook must return an element tree, a nested description of boxes, text, and controls. The elements come from `$.ui.resolve(e)` as functions that take props, with inner elements and strings placed in `children`. JSX is an option in `.tsx` and `.jsx` modules, provided the elements are destructured from `$.ui.resolve(e)` first.

**What makes a tree invalid?** A prop that an element doesn't take, or a child where none goes. This JavaScript hook body has the first mistake:

```javascript
const { Text } = $.ui.resolve(e)
return Text({ bogusProp: true, children: ['Count: 0'] })
```

The hook fails, and a `hook skipped` line reports the mod and the rule:

```text
my-mod: ui.render hook skipped: returned the wrong shape (a tree Pane refuses: Text prop "bogusProp" is not allowed)
```

**Which props does `Text` take?** They include `color`, which is a theme key or a color such as `'red'`, along with `bold`, `dimColor`, `italic`, `maxLines`, and `wrap`. Values for `wrap` include `'wrap'`, `'truncate'`, `'truncate-start'`, `'truncate-middle'`, `'truncate-end'`, and `'clip'`.

**Can correct props still be a problem?** Yes, on an older release. `maxLines` and `'clip'` need Claude Code v2.1.326 or later. `size`, `weight`, `mono`, and `tabular` need v2.1.299 or later, and earlier releases don't draw a tree containing one.

**Does all content go in `children`?** No. `Markdown`, which formats text like Claude's replies, reads from `text` and needs a `key` if you pass `onLinkPress`:

```javascript
Markdown({ key: 'help', text: '**Saved**', onLinkPress: openLink })
```

`Link` uses `href` plus an optional `label`, and `Code` draws a code block. These three and `Text` are available on every surface.